**C# question: my log lines read "phase wrph_… started". How do I print something human, and how do I close the right log span?**

Phase events in Claude Managed Agents (beta) carry IDs only. A phase is a named stage of a workflow run, and neither `workflow_run.phase_started` nor `workflow_run.phase_ended` includes the name. Save the `phases` list from `workflow_run.created`, then match the event's `workflow_run_phase_id` against each entry's `id` to get the name. In C# and Go that field is `WorkflowRunPhaseID`; Java uses `workflowRunPhaseId` and PHP `workflowRunPhaseID`.

To close a span, read `phase_started_id` on the end event. It holds the `id` of the start event being closed. The SDK names are `PhaseStartedID` in C# and Go, `phaseStartedId` in Java, and `phaseStartedID` in PHP.